Oskar's team hosts its Claude Code plugin catalog on a web server that rejects requests without credentials. While writing the organization's list of permitted catalogs, he looks for a spot in the entry to put the authentication details and can't find one.

In `strictKnownMarketplaces`, the managed-only allowlist of marketplace sources, a `url` entry requires the `url` field, which points to the hosted `marketplace.json`:

```json
{
  "strictKnownMarketplaces": [
    { "source": "url", "url": "https://plugins.example.com/marketplace.json" }
  ]
}
```

Authentication is configured in a different key. For authenticated access, Oskar sets the `headers` field in the marketplace's `source` object under `extraKnownMarketplaces`. The split follows what each key does: `strictKnownMarketplaces` decides what users may add and registers nothing, while `extraKnownMarketplaces` is the key used to pre-register the marketplace.